# Decision guide: which way to get Claude Code

**Is the terminal the right place?** Claude Code also runs on the web at claude.ai/code, as a desktop app, inside VS Code and JetBrains IDEs, and in CI/CD pipelines with GitHub Actions and GitLab. The choices below concern the terminal CLI.

**You want updates handled for you.** Choose the native install, which is the recommended method. It updates automatically in the background. On macOS, Linux and WSL the command is:

```bash
curl -fsSL https://claude.ai/install.sh | bash
```

**You prefer Homebrew.** Decide between two casks, the packages that Homebrew offers for Claude Code. `claude-code` follows the stable release channel, which typically trails by about a week and skips releases that have major regressions. `claude-code@latest` follows the latest channel and gets each version as soon as it ships. The stable cask installs with:

```bash
brew install --cask claude-code
```

Neither cask auto-updates. To receive new features and security fixes, run `brew upgrade claude-code` or `brew upgrade claude-code@latest`, whichever matches the cask you installed.

**You prefer WinGet.** Install with the first command below. WinGet installations do not auto-update either, so run the second one periodically for features and security fixes:

```powershell
winget install Anthropic.ClaudeCode
winget upgrade Anthropic.ClaudeCode
```

**You prefer a Linux package manager.** Claude Code can be installed with apt, dnf or apk on Debian, Fedora, RHEL and Alpine.

After any of these installs, `claude --version` confirms success by printing a version number followed by `(Claude Code)`.